The Activity Feed of Claude's Compliance API accepts a Console Admin API key (`sk-ant-admin01-...`) on two conditions. First, the Compliance API must already be enabled for the Claude Console organization. Second, the key must carry `read:compliance_activities`, the scope that reads the feed, and it receives that scope only when it is created while the Compliance API is on. A key's Compliance API scopes are set at creation and never grow.